The gap-surfacer skill in Anthropic's regulatory-legal plugin (claude-for-legal repository) tells Claude to offer a dashboard in two situations: when the gap tracker surfaces more than about 10 open gaps, and any time the user asks. The offer follows `## Outputs → Dashboard offer for data-heavy outputs` in CLAUDE.md. For this skill it is shaped as counts by severity, a timeline of gaps by due date, and a sortable grid with owner, status and last-touched date.